**Q: My Claude widget says "Can't use Stripe." What else is off limits?**

Custom widgets in Claude for iOS (beta on Pro, Max, and Ultra) can't use:

- Claude Docs, including its documents and sheets, though Google Sheets works
- Claude Data
- Most finance, health, or fitness apps, such as QuickBooks, TurboTax, Credit Karma, Stripe, and Strava
- Some other connectors that the directory lists under finance or health
- Connectors that start Claude Code sessions

A widget that needs one of these tells you, as yours did. Finance, health, or fitness information can still reach a widget by other routes: a connector you add yourself, a website, or an email.